**Giving Claude a new rule partway through a cached chat**

A developer may want to tell Claude, many turns into a conversation, to start answering in shorter paragraphs. With prompt caching on the Claude API, editing the top-level system prompt to say so invalidates the cache from the system level on. To keep the cached prefix intact, write the instruction as plain message text and append it to `messages` under the system role. That appended entry, `{"role": "system"}`, is called a mid-conversation system message, and it works only on models that support the feature.